An escape-room venue gives players a chat companion on `claude-opus-5-5`. It can describe the room at any time, may reveal hints only after ten minutes, and should go quiet on hints again for a short spell after each one.

Mid-conversation tool changes, a Messages API beta enabled by a header such as `inline-tools-2026-09-15`, map onto this with three rules. First, anything declared in `tools` is offered from the beginning, which suits `describe_room`. Second, a tool declared with `defer_loading: true` stays withheld until a `tool_addition` block surfaces it, so `give_hint` gets that flag and an addition at minute ten. Third, a `tool_removal` block withdraws a tool, and a later `tool_addition` offers it again, which handles the quiet spell.

These blocks sit in the `content` of appended `role: "system"` messages. Each one applies from its own position forward, while `tools` itself never changes.